The browser use tool's basic exchange on the Claude Messages API has four steps:

1. Send a request whose `tools` array contains `{"type": "browser_toolset_20260801"}`.
2. Receive a response with `stop_reason: "tool_use"` and one or more member `tool_use` blocks, each requesting one browser action such as `navigate`.
3. Have your executor, the part of your application that drives the browser and produces tool results, run those calls.
4. Send the `tool_result` blocks back in your next request.